**Pull request description: add screenshot pruning to the desktop agent**

**Why.** Our agent drives a desktop through the Claude API's computer use tool. Every screenshot adds roughly 1,000–1,800 input tokens, and the history has to be shortened before it reaches the API's limits on image count and request size. The model we use has preserved thinking, for which on-demand compaction (beta) is the preferred method. This service can't adopt compaction yet, so the change prunes older screenshots and handles the thinking blocks that pruning invalidates.

**Pruning schedule.** Every 25 turns, all screenshots except the last three are removed. Batching matters because dropping one screenshot each turn would invalidate the prompt cache each turn. If captures ever exceed the stricter width and height limit for requests with more than 20 images, the schedule must tighten so that a request never holds more than 20.

**Adaptive path.** After the first prune, a session flag stays on. The first pruned request and every request after it then carry:

1. the beta header `thinking-binding-controls-2026-08-01`
2. `thinking.type` set to `"adaptive"`
3. `thinking.block_binding.prefix_mismatch_behavior` set to `"drop_block"`

With all three in place, the API drops the invalidated thinking blocks.

**Fallback path.** `"drop_block"` doesn't work with a `thinking.type` of `"disabled"` or `"between_tools"`. For sessions that use one of those values on a model that accepts it, our code records the position of the earliest pruned screenshot and strips each `thinking` and `redacted_thinking` block that follows it.

**For reviewers.** Please check that the session flag is never reset mid-session, and that the fallback removes both block types.